**`/loop <prompt>` alongside `loop.md`**

`/loop <prompt>` schedules an additional repeating prompt in a Claude Code session that also uses `loop.md`. The `loop.md` file holds only one default prompt, the one a bare `/loop` runs, so extra prompts are scheduled separately:

```text
/loop 5m check the deploy
```

Asking Claude directly, in natural language, is the other way to add a scheduled prompt beside the default.